**Q: What errors should my code handle when it calls the Claude API to create an RBAC group, and where is the specific code in the response?**

The Create RBAC Group endpoint, `POST /v1/organizations/rbac_groups`, has one listed error code: `sandbox_egress_restricted`, returned with HTTP status 403. You find it in the response body as the value of `error.details.error_code`, so read that nested field and compare it against the string.

That code isn't the only possible failure. Like any method of the Claude API, this endpoint can also return the general HTTP errors, so your handler needs a path for those too. Remember as well that the RBAC Groups API serves Claude Enterprise organizations only.